# Threads inside a Managed Agents session on Amazon Bedrock

In the beta Managed Agents endpoints that the Claude API offers on Amazon Bedrock, a session thread is an execution thread within a session. Every session has exactly one primary thread. It may also have child threads, and their number can be zero or more.

The field `parent_thread_id` expresses the relationship between threads. On a thread that another thread spawned, it holds the ID of that parent. On the primary thread it is null, so a null value marks the session's primary thread.

A thread is represented by a `BetaManagedAgentsBedrockSessionThread` object, whose `type` is `"session_thread"`. Besides `type`, the object has ten fields: `id`, `agent`, `archived_at`, `created_at`, `parent_thread_id`, `session_id`, `stats`, `status`, `updated_at` and `usage`. This object is what Archive Session Thread returns. That endpoint acts on one thread per call, through `POST /anthropic/v1/sessions/{session_id}/threads/{thread_id}/archive`.

The `agent` field holds the resolved agent definition for the thread. It is a snapshot, captured at the moment the thread was created. The multiagent roster is not repeated in it. A program that needs the roster reads it from the `agent` field of the session instead of from the thread.

For example, a thread whose `agent` has the `name` "Researcher" and the `version` 1 was created from version 1 of that agent. If its `parent_thread_id` is null, it is the session's primary thread, and if the field holds another thread's ID, that other thread spawned it.